**Q: How do the agents fixing test failures in the Claude Code Migration Kit check their fixes if they can't run the tests?**

They don't run the tests themselves. The Claude Code Migration Kit's test deny rules take the logic it uses for the compiler, which is denied to loop agents and run by a single script, and apply it to Step 6, the stage with the fix loops. Fixer agents work read-only from failure evidence, and only the build daemon re-runs tests. To enforce this, the test denies in `.claude/settings.json` are re-activated for Step 6. The deny list is a template, so it needs your target's own test commands substituted in.